# How to try out a channel in Claude Code

In Claude Code, a channel is a way for an MCP server to send notifications that Claude listens for during a session. Two CLI flags turn channels on, and a third helps when something misbehaves.

**1. Load a channel you are still developing.** A channel that is not on the approved allowlist needs `--dangerously-load-development-channels`, which exists for local development. It takes two kinds of entries, `plugin:<name>@<marketplace>` and `server:<name>`:

```bash
claude --dangerously-load-development-channels server:webhook
```

Start this in an interactive session. The flag prompts for confirmation, and Claude Code ignores it when `-p` is present.

**2. Listen to a channel plugin.** The `--channels` flag, which is in research preview, names the MCP servers whose channel notifications Claude should listen for in this session. Write each as `plugin:<name>@<marketplace>`, and separate several entries with spaces:

```bash
claude --channels plugin:my-notifier@my-marketplace
```

Check your sign-in first, because `--channels` requires Anthropic authentication through claude.ai or a Console API key.

**3. Narrow the debug output.** `--debug` turns on debug mode and can filter by category. Join the filter to the flag with an equals sign:

```bash
claude --debug='mcp,startup'
```

Another valid filter is `--debug='!mcp'`. The `=` form is the only one that binds the filter. Writing the categories after a space still enables debug mode, but the output is not filtered.